A crafted server configuration, passed along as a link or pushed through social engineering, could make a Model Context Protocol (MCP) client run arbitrary commands on the user's machine. The exposure affected clients supporting one-click installation of local MCP servers, and it existed because the MCP specification of the time set no explicit security requirements for installation flows on the client side. The proposal written to address this vulnerability is SEP-1024, created on 2025-07-22 and since finalized.